An instructional designer on a Claude Team plan made an onboarding quiz in a chat and passed the link around her company. The quiz is now out of date, so she posted a message asking people to ignore the old link. New hires keep opening it anyway.

She can withdraw it herself. The quiz is a legacy artifact, an artifact made in a chat and shared with "Share & copy link," and on Team and Enterprise plans it takes two steps to unshare:

1. Click "Share" in the upper right corner of the artifact.
2. In the Artifact shared modal, click "Unshare."

Only the creator can unshare a legacy artifact, so this job falls to her. An owner won't find the quiz under Published artifacts in Organization settings > Artifacts, because legacy artifacts aren't listed there.